# Decision guide: should a Code Artifact download set `multi_file_format=zip`?

In the Claude Compliance API, the Download Code Artifact Version Content endpoint (`GET /v1/compliance/apps/code/artifacts/{artifact_id}/versions/{version_id}`) leaves two choices once you know the Artifact: which version to fetch, and whether to ask for an archive.

**Which version?** Take `version_id` from the Artifact's `versions` list. It is an opaque identifier, so you select one from that list and send it unchanged.

**Archive or no archive?** The endpoint has a single query parameter, `multi_file_format`. It is an optional string, and `zip` is the one value it accepts, so you either send `multi_file_format=zip` or omit the parameter.

| The version you want | What `multi_file_format=zip` does |
| --- | --- |
| Cannot be returned as a single file, such as one with more than one file | Requests a ZIP archive that includes an index named `files.json` |
| Can be returned as a single file | The response can still be that single file |
| Belongs to a Claude Doc or a Claude Sheet (`artifact_type` is `claude_docs` or `claude_sheets`) | The version never comes back as a ZIP |

For a Doc's text or a Sheet's data, use `GET /v1/compliance/apps/code/artifacts/{artifact_id}/content?multi_file_format=zip` instead.

**How do you handle the response?** Sending the parameter does not guarantee an archive, as the second row shows. Read the file name in the `Content-Disposition` response header and branch on its ending. A name that ends in `.zip` means you received an archive. Otherwise the name is `{artifact_id}-{version_id}.txt`, whatever the content is, and the body is one file that should not be unzipped.